The project plan at a car dealership software vendor has a final milestone: "old bucket gone by end of quarter." The vendor uses Claude Platform on AWS, and its sales assistant's workspaces no longer write to that Amazon S3 bucket.

The milestone needs to change. The bucket was customer-owned storage for Enterprise Frontier Safeguards (EFS), which is in beta. After it came off the last workspace, its status became **Draining**, meaning that no workspace uses it now but one did. Elsewhere, deleting the storage destination ends that status. On Claude Platform on AWS, a storage destination can't be deleted once a workspace has used it, so the bucket goes on showing as **Draining**.

The vendor should plan on keeping both the bucket and Anthropic's access to it. The step of removing the bucket's IAM roles waits unless the Anthropic account team tells the vendor to go ahead.